"We don't call the Claude API directly, so that rule isn't ours," reasons a developer whose ski-resort snow-report writer reaches Claude through Amazon Bedrock. He is about to point it at `global.anthropic.claude-opus-5-6` on `bedrock-runtime`.

The rule does reach him. Claude Opus 5.6 requires 30-day data retention unless the organization is eligible to use it with zero data retention, and that requirement also applies on cloud platforms, where data retention might need to be turned on.

Amazon Bedrock adds two points to review before switching. Retention that the account already turned on for another model can also apply to Claude Opus 5.6, so he should look at the account's current setting first. And anyone working in AWS GovCloud (US) should check who can use the model there.